Months ago, Nadia's predecessor uploaded a grant-writing skill for a conservation nonprofit's Claude Team organization. Nadia, now an Owner, looks through the main table of plugins and skills, doesn't find it, and starts hunting for the original file so she can upload it again.

One more place is worth checking first. On Claude Team and Enterprise plans, the **Plugins & skills** page in **Organization settings** has an **Organization skills** tab. It holds skills the organization uploaded that haven't moved into the **Inventory** tab yet, **Inventory** being the table that lists the organization's plugins and skills and who can use each one. If the grant-writing skill hasn't moved, it is on **Organization skills**.

The tab is conditional: it appears only while the organization has some skills in that state. An Owner who doesn't see it has no uploaded skills still waiting to move.